# Product brief: the "Where should we reach you?" screen

A booking app sends reservation reminders by email and lets people log in through signing in with Claude (a Beta Service; details can change). This brief explains to designers which data the app has after login and when to show a contact form. The data comes from the ID token, a signed set of claims about the person.

**The address.** With the `email` scope, the `email` claim holds the address on the person's Claude account. Some accounts use an Apple relay address ending in `privaterelay.appleid.com` or `private.icloud.com`. Reminders might never reach those, so the screen asks the person for a contact address.

**Whether it is verified.** The `email_verified` claim also depends on the `email` scope. It has two states, `true` or missing, and never reads `false`. At sign-in, missing means unverified. Three ways of signing in to Claude produce `true`:

- Google, when Google reports the address as verified
- The organization's single sign-on, when the address is on one of its verified domains
- A link or code that Anthropic emailed to the address and the person used to sign in

**How and when they signed in.** `auth_time` gives the time of the person's last authentication to Claude. `amr` gives the method as an array of one value:

| `amr` | Meaning |
| --- | --- |
| `otp` | Emailed sign-in link, sign-in code, or organization invite link |
| `fed` | Google, Apple, Microsoft, or single sign-on |
| absent | Anything else |

Because `fed` groups four providers, it can't tell the screen which one was used. The screen bases its decision on the address's domain and on `email_verified`.